Moving from the singular `category` of hillclimb schema v1 to schema v2 (the claude-api skill's eval report format) means placing that value first in an ordered list of strings. The report UI clusters eval rows by the first entry and treats everything after it as secondary filters.

```json
{ "tags": ["refunds", "multi-turn", "hard"] }
```

This row groups under `refunds`, while `multi-turn` and `hard` serve for filtering. The list is the optional `tags` field on `Example`, and the grouping key is `tags[0]`.